**Is the Safeguards collection only rules and penalties?**

*My impression was that the Safeguards area of the Claude Help Center is just policy enforcement. Does it have anything for API developers or about supporting users?*

It has both. Developers will find an article named "API Safeguards Tools" in the Safeguards collection. On the user support side, "Crisis Helpline Support in Claude" documents crisis helpline support within Claude. For the general picture, "Our Approach to User Safety" describes how Anthropic approaches the safety of its users. Enforcement topics such as warnings and appeals do appear in the collection, but they sit alongside these three articles on API tooling, crisis helpline support, and user safety.